**What values are legal for `ports` in a Claude Tag domain entry?**

*I'm writing a shared helper that builds both allow and block entries for our Bundle. I assumed I could pass `null` for ports in either case as a wildcard.*

That assumption holds for only one of the two. `ports` sits inside `match` and lists port numbers in the range 1 to 65,535. For a block entry, `null` is valid and matches every port. For an allow entry, `ports` must be a list, so your helper needs a branch:

```json
{"match": {"hosts": ["example.com"], "ports": null}, "action": {"type": "block"}}
```

```json
{"match": {"hosts": ["example.com"], "ports": [443]}, "action": {"type": "allow"}}
```

This is the behavior of the Claude Tag API beta, which only Claude Enterprise organizations can use.